The `xhigh` and `max` effort levels, among the higher settings that control how much Claude Fable 5.2 thinks and how many tokens it uses, were linked to a new subagent behavior. In an agentic coding product at higher effort such as these, Anthropic saw Claude Fable 5.2 start subagents to check its own work. Claude Fable 5.1 did not do this on the same tasks.